**`Edit(/.env)` and other `Edit` deny rules in Claude Code**

`Edit(/.env)` is an `Edit` deny rule for the `.env` file in the project root. Rules like it go under `permissions.deny` in `.claude/settings.json`, one per path. They block some of the shell commands Claude could use to get around a `PreToolUse` file-protection hook, which covers only the `Edit` and `Write` tools. The rules don't close every route: Claude can still change `.env` in other ways. Configure the sandbox to limit which files commands can write to.